**`experimental-ext-<name>` repositories and the move to Beta**

An `experimental-ext-<name>` repository holds only Experimental work on a Model Context Protocol (MCP) extension. Under SEP-3392 (created 2026-09-25), an extension there enters Beta by moving into an `ext-<area>` repository, under `specification/beta/`. The destination is either an existing repository for that area or a new one that the Core Maintainers create. They MAY create it by renaming the experimental repository, which they did for `ext-tasks` and `ext-skills`.